**Ending an engagement in a Zoom Contact Center iOS app**

To clean up after an engagement, an iOS app built on the Zoom Contact Center SDK calls an end method specific to the service in use. Logging out or uninitializing the service is not a fixed step, since service `logout` and uninitialize patterns apply only when needed by the flow design. The contact-center skill of the Zoom plugin for Claude, in `anthropics/knowledge-work-plugins`, names three end methods under its cleanup heading: `endChat`, `endVideo` and `endScheduledCallback`.